Before a portal can send `user.message` events to the hosted anthropics/commerce-agents merchant agent and read the event stream that comes back, three ids have to be in hand: the agent's, an environment's and that of a vault containing the credential for the MCP server. URL matching is how Managed Agents links that vault entry to the server named in the manifest. The ids go in this body:

```json
{"agent": "<AGENT_ID>",
  "environment_id": "<ENVIRONMENT_ID>", "vault_ids": ["<VAULT_ID>"]}
```

Posting it to `https://api.anthropic.com/v1/sessions` creates the session.